**Q: I run IT for our Claude Enterprise org. Is there an API call that shows which connectors people have been asking for, newest first?**

Yes. The List Connector Requests endpoint of the Claude API does this:

```
GET /v1/organizations/connector_requests
```

It returns your organization's Connector Requests, ordered with the most recently requested first, so the latest asks appear at the top of the first page. Each Connector Request collects the requests that your members made for one connector in claude.ai's connector directory.

The endpoint is part of the Connectors API, which is in beta and open to Claude Enterprise organizations only, excluding those with HIPAA readiness enabled. Send the header `anthropic-beta: ce-connectors-2026-09-16` with every call, because the endpoint returns `404` without it.